**Comparison: issues that get closed and issues that get engagement in claude-cookbooks**

The review-issue command in `anthropics/claude-cookbooks` (file `.claude/commands/review-issue.md`) has Claude draft replies to GitHub issues by type. Some types point toward closing the issue, and others toward a continued exchange.

**Types that head toward closing**

Spam or noise receives no reply: Claude recommends closing without comment, while flagging security concerns if there are any. A duplicate gets a reference to the original issue or pull request (PR) and is closed as a duplicate where that is appropriate. Community resources, meaning external projects that people share, get the friendliest exit. The command states that the repository is for cookbook issues rather than community showcases, so Claude thanks the author, redirects them and closes the issue afterward. Its example names two venues, the #share-your-project channel on Anthropic's Discord and r/ClaudeAI on Reddit.

**Types whose reply depends on a finding**

For a bug report, Claude thanks the reporter and verifies the problem if it can. Three results are possible:

- Valid and simple: the reporter is invited to open a PR using signed commits.
- Valid and complex: the reply acknowledges the bug and indicates it is on the radar.
- Already fixed: the reply points to the PR or commit that fixed it.

A cookbook proposal splits two ways. Promising ideas draw expressed interest, plus clarifying questions if needed. Ideas that don't fit draw a polite explanation and a pointer to appropriate resources. In the example redirect, the repository describes its focus as showcasing Claude's native API capabilities and asks the proposer to consider which Claude features to demonstrate instead of translating patterns from external frameworks.